An administrator setting up enterprise managed authorization (auto-connect) can ask the authorization server of an MCP server to trust an identity issuer. Acceptance, refusal and an unclear answer all produce an entry in the Claude Compliance API activity feed. A missing entry does not prove that no attempt took place. If the administrator declined at the authorization server's sign-in page, or the attempt otherwise stopped before Claude tried to send the request, it usually goes unrecorded, and in rare cases so does an attempt that progressed further. GET `/v1/compliance/activities` returns these entries with the type `mcp_server_managed_auth_issuer_registered`.